Waiting for Claude to finish what it is doing is the fix when Claude Code prints `/ship can't start from a queued message`. Once Claude is done, enter the command a second time. The restriction on queued messages covers both pull request commands: `/ship`, which opens one, and `/steward`, which follows up on an open one and shows the same wording under its own name.